**The Finance plugin is optional for controls documentation**

The Finance plugin for Claude Cowork is a helpful starting point for SOX work, but drafting controls documentation does not depend on it. If an admin manages plugins and the Finance plugin isn't available yet, the user can skip adding it. A prompt asking Claude to write the process narrative, build the risk and control matrix and draw the flowchart works without the plugin.